**Q: Is there anything built for teaching in the district setup, like state standards, or is it only the general Claude product?**

Two teaching-specific pieces come with a Claude for Teachers organization for a US K-12 school or district. The first is the K-12 teaching plugin. The second is the Learning Commons connector, which provides state standards, the underlying learning components and progressions, and high-quality curricula. Both are included at no cost alongside the full Claude Enterprise product. Admins choose which connectors teachers can reach, and none are on by default, so an admin has to enable Learning Commons before teachers can use it.